**My pre-upgrade script counts anything that doesn't print `reachable` as a pass. It tests egress from self-hosted Claude Managed Agents sandbox pods. Sound logic?**

No, it would pass tests that never ran. The manual version of the sandbox startup checks, used for `closed` and `gateway` egress modes on Kubernetes, is this command:

```bash
kubectl -n cma exec <pod-name> -c worker -- nc -z -w 3 <address> <port> && echo reachable
```

It has three outcomes. Printing `reachable` means that the startup check would fail. A blocked address leaves `kubectl` reporting the exit code and nothing more. An error about the pod, or about `nc` itself, means that the test didn't run, which says nothing about blocking. Have the script treat that third outcome separately from a pass.